A genealogy website's internal tool shows Anthropic access events, and the most recent ones carry a number. One event shows `0`, and the tool's truthiness check labels it "not logged" while labelling all the others "committed".

Both labels are wrong. The number is `transparency_log_leaf_index`, found on Access Transparency events in Claude Platform's Activity Feed. It is the event's zero-based position in the organization's transparency log, a beta feature for eligible customers, so `0` is the first leaf.

The field is also only a pointer. Its presence does not prove that the event is in the log. Before marking anything committed, the tool should verify an inclusion proof from the Compliance API. That proof shows the specific event is present at its position under a checkpoint, the signed statement that commits to the log's contents.